Revoking or disabling a customer-managed key (CMEK) cuts off Anthropic's ability to read the data encrypted under it. A CMEK is a key kept in your own key management service and attached to a Claude Platform workspace, with access through Enterprise Frontier Safeguards (beta) or Enterprise Data Controls. Once the revoked or disabled key stops working, Anthropic can't decrypt what it protects. That state lasts until you re-enable the key or restore Anthropic's access to it.